User-written rules can be checked at four moments: before a tool such as Bash, Edit or Write runs, after a tool has run, when Claude wants to stop working, and when the user submits a prompt. Those events are named PreToolUse, PostToolUse, Stop and UserPromptSubmit, in that order. The generic hooks attached to them, which load `.claude/hookify.*.local.md` files and look for a rule matching the current operation, are installed by the hookify plugin.